**Q: My understanding is that Zoom Virtual Agent scopes all begin with `zva:` and none of them has a `:master` version. Is that accurate?**

That matches what the granular OAuth scopes reference in the partner-built Zoom plugin's oauth skill (`anthropics/knowledge-work-plugins`) shows. Zoom Virtual Agent, abbreviated ZVA, has its scopes under the `zva:` prefix, and no `:master` variant appears for any of its endpoints.

The reference divides them into two groups. Knowledge Management covers articles and sync, with scopes such as `zva:read:km_article`. Report covers ZVA engagements, query details, surveys, variable details and transcripts, with scopes such as `zva:read:list_surveys:admin`. Some endpoints are listed in both plain and `:admin` forms, and others in the `:admin` form only.